An attendance clerk has watched the list of kids who miss day after day grow longer and wants to know how common the problem is across the country. John Kennedy, formerly founder and CEO of Mesa (acquired by Panorama in 2023), gives a figure in Anthropic's case study on Panorama, a company that offers Claude-powered tools to K-12 educators. He says, "About 20% of students nationwide are now chronically absent, missing over 10% of school days, making coordinated support even more crucial." Chronic absence, in his usage, means missing more than a tenth of school days. The case study adds that the pandemic worsened the challenges of spotting struggling students and supporting them in time.